# Where to look when a Claude Sonnet 5.6 call goes wrong

Problems after a move to Claude Sonnet 5.6 don't all show up in the same place. Monitoring that watches only HTTP errors catches some and misses others. Here is one example for each place.

## In the HTTP status

The advisor tool, which is in beta, fails right away when the request names an advisor that Claude Sonnet 5.6 doesn't accept. Claude Sonnet 5.5 and Claude Opus 4.8 are two that return a 400 error. The accepted advisors are Claude Mythos 5.2, 5.1 and 5, Claude Fable 5.2, 5.1 and 5, Claude Opus 5.6, 5.5 and 5, and Claude Sonnet 5.6 itself.

## In individual batch results

Suppose a batch request sets `max_tokens` to 200,000 and sends the `output-300k-2026-03-24` beta header. Creation succeeds, so the submit step reports nothing unusual. That header doesn't raise the output limit of Claude Sonnet 5.6, however, and each request above 128,000 receives an `errored` result. Check the results for that value, lower `max_tokens` to 128,000 or less, and spread longer output over multiple requests.

## In the stop reason

Every response reports why it ended. If a Claude Sonnet 5.6 response fills the context window, the reason is `model_context_window_exceeded`. A handler carried over from Claude Sonnet 4 needs a branch for that value.

## Nowhere that your code can read

A successful advisor call has a blind spot. With Claude Sonnet 5.6, the advice comes back encrypted in an `advisor_redacted_result` block. Application code can't read it, so logs and dashboards can't display the text of the advice.